Aymeric Zhuo, co-founder of Agemo, the company behind the workflow automation platform CodeWords, said: "Automation still requires a technical mindset and has a high barrier to entry even with visual no-code builders." Anthropic's case study on CodeWords added its own description of the problem, stating that traditional automation platforms force users to think like programmers and to map out logic flows and error handling manually.